A property-management dashboard has a button that sends a Claude session a message asking it to summarize tenants' open repair issues. The C# developer wants that action to have a name of its own in the traces, with the Claude call underneath.

`ActivitySource`, from `System.Diagnostics`, creates that parent span, the trace record for your own operation. Start an activity and make the Anthropic C# SDK call within its `using` block:

```csharp
using System.Diagnostics;

var source = new ActivitySource("MyService");

using (source.StartActivity("summarize_issues"))
{
    // parameters holds a user.message event.
    await client.Beta.Sessions.Events.Send(session.ID, parameters);
}
```

The call shown sends a `user.message` event to an existing session through the SDK's `Beta` namespace. Because it runs inside `summarize_issues`, that span contains the SDK span, which contains the Claude API span. Add `"MyService"` to the OpenTelemetry tracer provider with `AddSource`, next to `com.anthropic.sdk.csharp*`.